**How memory reaches a self-hosted sandbox and returns**

Getting a memory store's contents into a self-hosted sandbox, and returning any changes afterward, works by download and sync. For a Claude Managed Agents session that attaches memory stores there, every attached store is downloaded into the sandbox and changes are synced back. Anthropic's changelog of August 19, 2026 assigns this job to workers in three languages: the Python worker, the TypeScript worker, and the Go worker.